The login server at a seed and fertilizer distributor is old, and every app that uses it has to be entered by hand by an administrator. A developer wants members in Claude Enterprise to sign in to the company's order-history MCP server through a connector.

You need your own OAuth client when the authorization server supports neither of two options: dynamic client registration, or Claude's OAuth client, which uses a Client ID Metadata Document. The distributor's server supports neither, so the developer does three things:

1. Registers a client with the authorization server.
2. Sets that client's callback URL to the address below.
3. Records the client ID.

```
https://claude.ai/api/mcp/auth_callback
```

Had the server supported either option, a hand-registered client might not be required. One exception matters for tunnels: the **Tunnel OAuth configuration** setting works with dynamic client registration or your own client.